Connecting one's own browser or desktop automation to Claude's browser use tool or computer use tool takes two steps: write a subclass, then give it a single method for each tool that drives the automation. The parent is the matching class in Anthropic's Python or TypeScript SDK, announced as a beta on October 7, 2026.